A school district's IT coordinator supports a curriculum director who remembers that a textbook choice came up in some call in early March but cannot recall which one. The coordinator needs to know what to set up so the director can find it by subject.

In the Zoom plugin's zoom-mcp skill, this is the semantic search and meeting assets path of the Zoom MCP server, meant for users who start from content, a topic or a time range. It has three prerequisites. Two are scopes, the named permissions that the tools require: `meeting:read:search` for the `search_meetings` tool and `meeting:read:assets` for the `get_meeting_assets` tool. The third is having AI Companion features such as Smart Recording and Meeting Summary enabled, which the skill lists as needed for useful recap data.

With these in place, the director can search for the topic, pick the meeting and retrieve its assets.